**What should I upsert on when syncing Claude Academy enrollments?**

*I've been appending every row from each incremental run, and my table now has repeats.*

Use the enrollment's `id`, a value such as `acen_01HXYZABCDEFGH`. An enrollment is one member's record in one Claude Academy course, and it keeps the same `id` when it changes, so a record from today's run can be matched to the copy you stored earlier.

Matching is needed for two reasons. A changed enrollment arrives under the `id` you already hold, and the Admin API's `updated_at_gte` filter, which limits the list to what changed since a timestamp, can also return enrollments that haven't changed at all. Replace the stored row with that `id` instead of appending. The endpoint is for Claude Enterprise organizations without HIPAA readiness enabled.